An advisor consultation in Claude Managed Agents (beta), where the primary thread gets guidance from an advisor model, emits no `agent.tool_use` events. No `agent.thread_message_sent` event appears on the session's event stream either. The platform composes the consultation input, so the agent doesn't send it. If you list the advisor thread's own events, the advice does appear there as an `agent.thread_message_sent` event. Amazon Bedrock does not offer advisor models.